**Keeping merged extracts labeled by quarter**

Once four extracts are joined into one long text, each still carries a marker for where it starts, where it ends and which quarter it describes. An opening XML-style tag states the quarter, the extract written by a Claude Haiku 5.5 sub-agent (a helper model that reads a PDF) follows, and a closing tag ends it before the next one begins:

```
<info quarter="Q1">...</info>
```

Claude Opus 5.5 gets the merged text in this labeled form together with the user's question. The format appears in the combined output of "Using Haiku as a sub-agent," a Python recipe published in the Claude Cookbook on March 13, 2024.